When "Anthropic could not assume the verify role" appears during **Test setup** for an Enterprise Frontier Safeguards (beta) bucket on Amazon S3, the remedy depends on which part of the Claude Console's deploy command was edited. One kind of edit goes straight to your Anthropic account team: a bucket name that differs from the one in the **Connect storage** dialog's command.